A project that needs image input, structured outputs and a context window of 1,000,000 tokens can match those requirements against a Claude model whose Models API record lists all three, along with up to 128,000 output tokens. The same record shows effort support, with `low` and `max` among the levels. Its thinking support comes with a limit: the `adaptive` type is available and the `enabled` type is not. The model is Claude Opus 4.8, whose ID is `claude-opus-4-8`.